**`CLAUDE_CODE_PLUGIN_SEED_DIR` with several directories**

`CLAUDE_CODE_PLUGIN_SEED_DIR` is the Claude Code environment variable that names plugin seed directories. Version 2.1.79 (March 18, 2026) changed it to support multiple seed directories in one value. The paths are separated by the platform path delimiter, which is `:` on Unix and `;` on Windows. A Unix example with two directories:

```bash
export CLAUDE_CODE_PLUGIN_SEED_DIR=/opt/seed-a:/opt/seed-b
```